`mountPath` in Java and PHP, `MountPath` in C# and Go, and `mount_path` in Python all name the same field on a file resource in Claude Managed Agents (beta). It sets where a mounted file is placed in the session's sandbox, and you may leave it out. Either way, give the uploaded file a descriptive name, because the agent needs to be able to identify it.